**Say a shopper wants everything for a backyard party on a fixed budget, then returns later asking where the delivery is. Can one agent cover both?**

Yes, the shopping agent in Claude for commerce (an open-source blueprint that you fork and adapt) handles both. It plans a coordinated set of items toward a goal such as an event, a trip, or a room, and fits the plan to a budget. It can search the catalog, compare finalists, and turn a described need into a shortlist and a recommendation. After that it fills the cart and hands off to your checkout. Order, delivery, return, and policy questions get answered from your own order and policy systems. Whatever the customer asks it to remember is applied in later sessions.